Sofia's webinar write-ups always open with who spoke and what the agenda covered, and she suspects readers leave before the interesting part. She has the transcript and slides in a folder that Claude can access in the Claude desktop app, and HubSpot is added as a connector. What she lacks is the wording of the request.

This prompt for Claude Cowork does the job:

```
Draft a blog post, a LinkedIn thread, and three short social posts from this webinar. Match the voice of our recent HubSpot posts, and lead each piece with the strongest point from the talk rather than a recap of the agenda.
```

The first sentence names each output format. The mention of HubSpot sends Claude to read published posts through the connector. The final clause addresses Sofia's problem by asking every piece to open on the talk's strongest point.